The Justworks Official MCP Server, a Claude marketplace listing that links a Justworks account to Claude, names HR professionals as its audience. Its listing says it is "Built for HR professionals who need their tools to work where they already are." According to the same listing, users can do three things within Claude: ask questions in plain language, run reports, and pull team data.